# Comparing the four identifier-bearing blocks under `sources`

In the Anthropic Terraform provider (public beta), the resource `anthropic_beta_claude_tag_slack_workspace` describes a Slack workspace that an organization has connected. Its `sources` schema has per-setting entries such as `sources.instructions` and `sources.model`, and four of the nested blocks inside those entries hold identifiers. All of the fields compared here are read-only.

| Nested block | Field | What it identifies | Starts with |
|---|---|---|---|
| `slack_channel` | `slack_channel_id` (String) | the channel | `slch_` |
| `slack_parent_channel` | `slack_channel_id` (String) | the parent channel | `slch_` |
| `slack_workspace` | `slack_workspace_id` (String) | the workspace | `slws_` |
| `slack_grid_channel` | `slack.channel_id` (String) | the channel, by Slack's identifier | `C` or `G` |
| `slack_grid_channel` | `slack.workspace_id` (String) | the workspace the channel is in, by Slack's identifier | `T` |

The first three blocks are alike in shape, since each has exactly one string attribute. `slack_channel` and `slack_parent_channel` even share the field name `slack_channel_id` and the prefix `slch_`; they differ in meaning, because one names the channel and the other names the parent channel. `slack_workspace` uses its own name, `slack_workspace_id`, and its own prefix, `slws_`. The parent channel and workspace blocks have these shapes under `sources.guest_policy` as well as under `sources.instructions` and `sources.model`.

`slack_grid_channel` is one level deeper than the others. Its only direct attribute is `slack`, described as "Slack's own identifiers for the channel under that other workspace." Inside `slack` are two strings, `channel_id` and `workspace_id`. The provider's documentation illustrates them with `C0456EFGH` for the channel and `T0123ABCD` for the workspace.